A workflow run in Claude Managed Agents (beta) is the execution of a program that an agent writes to run many agents, and one run can lead to another. When the agent reads a run's result, it is free to start a new run. A client that has just seen `workflow_run.status_ended` for its last open run therefore has to check again for open runs before it concludes that the work is done.